A yoga studio manager has signed off on twelve captions and twelve images laid out in a content calendar. She wants to know how each row turns into a queued post in HubSpot.

The canva-creator skill in Anthropic's small-business plugin answers this in its HubSpot staging reference: one API call per calendar row, so her calendar takes twelve calls. Each has this shape:

```
POST /marketing/v3/social/posts
{
  "campaignId": "<campaign_id>",
  "channelId":  "<hubspot_channel_id>",
  "content": {
    "body": "<approved caption text>"
  },
  "scheduledAt": "2026-06-03T10:00:00Z",
  "attachments": [
    {
      "url": "<canva_export_png_url>"
    }
  ],
  "status": "SCHEDULED"
}
```

`campaignId` links the post to its campaign, and `channelId` identifies the connected social account. `content.body` holds the approved caption, `scheduledAt` sets the send time, and `attachments` carries the image's `url`. The `status` field is set to `"SCHEDULED"`. Her account needs HubSpot Marketing Hub Professional or higher.